**An old snippet of mine declares `left_click = async (ctx, input) => { ... }` inside the class. Fine for Claude's computer toolset?**

Rewrite it. For the beta computer toolset in the Anthropic TypeScript SDK, tools are written as class methods, and arrow functions assigned to fields are the form to avoid. In a subclass of `BetaAbstractComputerToolset20260801`, your click handler becomes:

```typescript
protected override async left_click(
  ctx: BetaToolsetCallContext,
  input: BetaComputerLeftClickInput
): Promise<void> {
  await this.display.click(input.coordinate, input.text);
}
```

`this.display` is your own wrapper around the desktop, for example a VNC client. Apply the same change to every other tool in the driver, including `screenshot`, `cursor_position`, `type_` and `key`, so that each one is declared with `protected override async` method syntax.